**Q: We've shipped a few real-time apps, but this is our first Zoom Video SDK project in Unity. How should we model participants and streams so our state stays accurate?**

The partner-built Zoom plugin in Anthropic's knowledge-work-plugins repository covers this in its Video SDK Unity 5-Minute Preflight Runbook, under event and state handling. It makes three recommendations. Keep participant state keyed by user or session IDs. Reconcile subscribe and unsubscribe transitions for each kind of stream: video, audio and share. Finally, treat reconnect events and device-change events as first-class state transitions, so that your state model handles them explicitly alongside other session changes. The runbook lists these as items to confirm before deep debugging.